# Cowork as a tool for daily briefings

Cowork is a workspace in Claude. It reaches a person's tools through connectors, which link Claude to services such as Slack and Notion, and it reads from browser tabs through Claude in Chrome. Once messaging, task and dashboard sources are added, Cowork queries them in parallel.

The workspace lives in the Claude Desktop app. Remote sessions extend Cowork sessions to web and mobile as well, but their availability depends on the plan, so a user should check what their own plan includes.

These properties make Cowork a good fit for a daily briefing that spans several tools. Claude is connected to messaging, task tools and dashboards all at once, and it does three things with that access. It reads full conversation histories. It surfaces discussions that the user was not part of. It also ties a metric to the threads behind it, so a number on a dashboard arrives together with what people said about it.

The briefing that comes out is structured and ordered by priority. Where information from different platforms concerns the same matter, Claude synthesizes it into a single item. A dashboard alert might report that pipeline velocity is down 15% this week and, in the same entry, point to a #sales thread in which Maria mentioned two deals slipping to next quarter. A Slack item might say that Lisa tagged the user in #ops-team about a vendor contract renewal and add that this relates to a Notion task due Friday. In both cases the reader gets one entry that already joins two sources.